A hotel chain already gets its Claude access through Amazon Bedrock and wants an agent that reconciles nightly booking exports. Its architect is drawing the system diagram and needs two labels: who runs the agent service, and where the agent's commands execute.

Claude Managed Agents is in beta on Amazon Bedrock, and both answers are specific to that platform. AWS operates the service there. The agent's built-in tools run in the hotel chain's own AWS account or on its own machine.

For setup, the architect follows AWS's documentation. The similarly named Claude Platform on AWS is a different offering, where Anthropic operates the service. On the Bedrock diagram, then, the service box is labeled AWS, and the tool-execution box sits inside the chain's AWS account or on one of its machines.